**When `apt` stops installing anything after a Claude Desktop install**

An Ubuntu device where `apt` no longer installs any package, not even Ubuntu's security updates, may have an unfinished Claude Desktop install. This happens when installing the offline package of Claude Desktop on third-party (3P) from a `.deb` file was interrupted. The block lasts until you repeat the install command, such as `sudo apt install ./claude-desktop-offline.deb` run from the folder containing the file.